A business owner tells her counsel that since they are purchasing only the equipment, brand and product range, and not the company itself, the seller's old problems stay behind. The diligence-issue-extraction skill in Anthropic's claude-for-legal corporate-legal plugin warns against that assumption in its guidance on successor liability. It notes that even in asset deals, three doctrines can transfer liability to the buyer: "de facto merger," "mere continuation," and "product line." The skill describes this as the analysis that surprises buy-side clients who think they are buying assets clean. Among the points it tells Claude to flag is whether the purchase agreement has an assumed/excluded-liabilities schedule that actually covers the known exposures. The output is a draft for attorney review, and a lawyer decides what it means for the deal.